About 47 MB is the smallest figure in one published size table for embedding Zoom meetings in a mobile app, and it applies to an Android configuration with only the `armeabi-v7a` CPU architecture. An `arm64-v8a`-only Android configuration is listed at roughly 71 MB, and including both architectures raises the number to roughly 97-108 MB. On iOS, the universal build covering all architectures is roughly 107 MB. These numbers describe the Zoom Meeting SDK, as reported in the SDK Size Optimization guide of the Zoom plugin in Anthropic's `knowledge-work-plugins` repository.